**`--permission-mode` and `--dangerously-skip-permissions` in Claude Code**

`--permission-mode` is a Claude Code flag that takes precedence over the `permissions.defaultMode` setting for one session. `--dangerously-skip-permissions` is its equivalent for `bypassPermissions`, the mode that runs everything without asking, and it overrides the setting in the same way. While `permissions.disableBypassPermissionsMode` is set to `"disable"`, Claude Code ignores `--dangerously-skip-permissions` and opens the session in another permission mode.